Seven tools make up the Claude plugin for FlitIQ's motor carrier data. Five have names starting with `flitiq_get_`: `flitiq_get_safety`, `flitiq_get_insurance`, `flitiq_get_inspections`, `flitiq_get_crashes` and `flitiq_get_authority`. The remaining two are `flitiq_search_carrier` and `flitiq_save_carrier`. In the Claude marketplace, the plugin that bundles them is listed under the name FlitIQ — FMCSA Carrier Intelligence.